**I want to sort subagent results by importance. Is severity a 1 to 5 number in Anthropic's orchestration mode example?**

It's a string limited to four values. The Python definition of `report_findings`, the tool through which subagents in this Claude API example return structured results, declares the field like this:

```python
"severity": {
    "type": "string",
    "enum": ["high", "medium", "low", "info"],
},
```

Sorting code has to work from those four labels. One level up, the report object has `"required": ["summary", "findings"]`. The `summary` value is a string holding two or three sentences of synthesis, and `findings` is an array of objects, each carrying its own `severity`. A report that leaves out either top-level key doesn't match the schema.